**Q: NOT_MET versus INSUFFICIENT in the anthropics/healthcare prior-auth rubric: does the outcome differ?**

In Lenient Mode, the default policy in the Prior Authorization Review Skill's `references/rubric.md`, the recommendation is the same and the follow-up differs. Both are ratings applied to the required medical necessity criteria, and either one leads to PENDING. When required criteria are rated NOT_MET, the rubric calls for requesting additional clinical documentation. When they are rated INSUFFICIENT, it calls for requesting the specific missing documentation. The two ratings part ways under Strict Mode, an optional edit to the rubric, in which NOT_MET becomes DENY while INSUFFICIENT stays PENDING.